**Q: I edited our Claude for PowerPoint manifest and redeployed it, but users still seem to get the old settings. I only changed a URL, so surely the version number doesn't matter?**

It does matter. Microsoft requires a higher version number for every manifest change, and a URL edit counts. Without a higher number, Office can keep using the old manifest, which would explain what your users see.

Raise the number in the `<Version>` element of the Claude for M365 add-in manifest, for example from `1.0.0.1` to `1.0.0.2`:

```xml
<Version>1.0.0.2</Version>
```

Then redeploy the manifest from the Microsoft 365 admin center. Do the same for each later change, such as moving `gateway_token` from the query string to the fragment after `#`.